# How to delete a Message Batch with curl on the Claude API

These steps remove one Message Batch through `api.anthropic.com`, using the Delete a Message Batch endpoint of the Message Batches API.

**Step 1: Make sure the batch is no longer running.** Deletion is possible only after processing has finished. If the batch you want to remove is still in progress, cancel it first and delete it afterwards.

**Step 2: Store the batch ID.** The endpoint's one path parameter, `message_batch_id`, is a string containing the ID of the Message Batch. Put it in a shell variable so that it can be inserted in the URL:

```bash
MESSAGE_BATCH_ID=msgbatch_013Zva2CMHLNnXjNJJKqJ2EF
```

**Step 3: Send the request.** With your API key in `ANTHROPIC_API_KEY`, run the following command. The `-X DELETE` flag sets the method, and the key travels as a bearer token in the `Authorization` header.

```bash
curl https://api.anthropic.com/v1/messages/batches/$MESSAGE_BATCH_ID \
    -X DELETE \
    -H 'anthropic-version: 2026-10-21' \
    -H "Authorization: Bearer $ANTHROPIC_API_KEY"
```

**Step 4: Read the reply.** The beta API reference names the returned object `BetaDeletedMessageBatch`. For the ID stored in step 2, a 200 response has this form:

```json
{
  "id": "msgbatch_013Zva2CMHLNnXjNJJKqJ2EF",
  "message_batch_id": "msgbatch_013Zva2CMHLNnXjNJJKqJ2EF",
  "type": "message_batch_deleted"
}
```

Compare the returned `message_batch_id` with the value you sent, and check that `type` reads `message_batch_deleted`.